Whether you need to handle a token after a Claude model declines a request depends on how the second attempt is sent. If you write that retry yourself, send the token from the refusal, which gets the previously cached part of the conversation billed at the cache read price. If server-side or client-side fallback performs the retry, that step is done for you. The benefit that the token redeems is Claude Platform's fallback credit.